**A labeled workbook used with Claude for Excel**

A workbook that Claude Desktop refuses to read through its local Microsoft 365 connector isn't thereby blocked when someone works on it with Claude for Excel. The same limit holds for Claude for PowerPoint, Word, and Outlook. The Microsoft Purview label list that caused the refusal, `sensitivityLabels` in the local connector's entry, doesn't govern content in any of those four products.